**Q: action-creator skill, Email Agent Demo: which tools is it allowed to use?**

Four: Write, Edit, Read and Glob. They are declared in the frontmatter, the metadata block at the top of the skill's `SKILL.md` file in Anthropic's `claude-agent-sdk-demos` repository:

```yaml
name: action-creator
allowed-tools: Write, Edit, Read, Glob
```

The skill's task in the Email Agent Demo is to create TypeScript action template files in `agent/custom_scripts/actions/`, each defining an email operation that a user can run with one click in chat. The `allowed-tools` line lists what the skill may use, and it names those four tools and no others.